Grounding AI in material an organization can stand behind, while keeping people involved, is the two-part rule that one nonprofit technology leader applies to grants, analysis and new rollouts of Claude. His exact wording was "Ground it in what you can stand behind, and keep humans in the loop." The speaker was David-Alexandre Jost, who gave this answer to Anthropic as Chief Technology and Innovations Officer at the Epilepsy Foundation.